**Q: I skipped "Model version settings" when deploying Claude in Foundry because I assumed it only pins a release. Does it do anything else?**

It does something important: for a Claude deployment in Microsoft Foundry, the **Model version** setting determines the hosting option. Foundry offers two, Hosted on Azure (an Anthropic-operated service on Azure infrastructure) and Hosted on Anthropic (an Anthropic-operated service on Anthropic infrastructure). In the new Foundry portal, choose **Deploy** and **Custom settings** on the model card, expand **Model version settings**, open the **Model version** dropdown, and select the version labeled with the hosting option you want. Not every model offers both; Claude Opus 5.6, for example, is hosted on Anthropic only.